The recording pipeline example in the Zoom plugin for Claude (`partner-built/zoom-plugin` in Anthropic's knowledge-work-plugins repository) describes how to ingest Zoom cloud recordings in four high-level steps:

1. Subscribe to recording-related webhooks, for example `recording.completed`.
2. When a webhook arrives, fetch the recording files via the recordings endpoints.
3. Download the files using authenticated requests, since `download_url` often requires an Authorization header.
4. Store the files in your own system, such as S3 or GCS, and track status.

A webhook here is an event notification that Zoom sends to the app.